**Q: I'm new to audio in Python. I send each of Claude's sentences to ElevenLabs and get back lots of little chunks. How do I turn them into one thing I can play?**

Collect them in two steps, as the Claude Cookbook's sentence-by-sentence ElevenLabs voice pattern does. First, write each sentence's streamed chunks into an `io.BytesIO()` buffer, which holds bytes in memory, and append the finished bytes to a list. Once all sentences are synthesized, join the list into one bytes object for playback.

```python
import io
from IPython.display import Audio

audio_chunks = []

# for each sentence; audio_gen comes from elevenlabs_client.text_to_speech.stream(...)
sentence_audio = io.BytesIO()
for chunk in audio_gen:
    sentence_audio.write(chunk)
audio_chunks.append(sentence_audio.getvalue())

# after all sentences
combined_pcm = b"".join(audio_chunks)
Audio(combined_pcm)
```

The list ends up with one entry per synthesized sentence, and `Audio` plays the combined result in the notebook.